**Can I set which instruction files Claude Code reads in JSON instead of clicking through /config? I'd like to commit it to the repo's settings.**

JSON works, but not from the repository. The **Project instructions** value goes in `pluginConfigs`, under `cc-plugin-agents-md@builtin`, which is the ID of the built-in plugin that reads `AGENTS.md`. This example makes Claude read both `CLAUDE.md` and `AGENTS.md`:

```json
{
  "pluginConfigs": {
    "cc-plugin-agents-md@builtin": {
      "options": { "instructionFiles": "claude-md-and-agents-md" }
    }
  }
}
```

Claude Code honors the entry in three places: `~/.claude/settings.json`, a file passed with `--settings`, and managed settings. It ignores the entry in project and local settings files. Versions before v2.1.285 need the older ID, `agents-md@builtin`.